# Design note: effort and task time on the Claude Messages API

Latency planning for a Claude agent has to account for `effort`, the parameter behind how much thinking, tool calling and self-verification the model performs. Defaults on the Messages API are model-specific: `medium` for Claude Opus 5.5, `high` for Claude Sonnet 5.5 and Claude Fable 5.2. Turning effort down is often faster and usually cheaper per task.

## The low end

Anthropic timed Claude Opus 5.5 at `low` and at `medium` on three benchmarks. On HLE, a typical task took 30% less time at `low` and the score fell 3.4 points. On an internal set of physics problems, time fell 47% and the score 14.0 points. On DRACO, time fell 84% and the score 13.3 points. One model thus faces three quite different trades between speed and accuracy.

The model matters as much as the task. An internal defect-search benchmark put Claude Opus 5.5 at `low` 34 points below its `medium` score, at about a fifth of the cost. Claude Fable 5.2 at `low` finished only 4.3 points under its `high` score and cost 37% less. A service that lowers effort for speed needs an accuracy measurement for its particular model and task.

## The high end

At the `xhigh` and `max` levels, Claude Sonnet 5.5 may begin self-initiated review passes after completing a task, adding time and tokens. Deployments at those levels can keep that work on the task through the system prompt: add the prompt found under "Thoroughness at `xhigh` and `max` effort" in the Prompting Claude Sonnet 5.5 guide.